# Welcome memo for new Java developers: our Maven MCP module

You will spend your first week in the module that links Claude to a Model Context Protocol (MCP) server running locally over stdio. Because this module manages the MCP client connection itself, it receives MCP types and must send Claude API types. Please don't write mapping classes for that. The Anthropic Java SDK has client-side MCP helpers that do the conversion, and they work alongside an MCP SDK, so both the Anthropic SDK and the MCP SDK are installed.

**Check your JDK first.** The base Anthropic Java SDK supports Java 8, but the helpers ship in a separate artifact, `anthropic-java-mcp`, which requires Java 17 or later. Java is one of two SDKs with a stated floor for the helpers. The other is Python, whose `mcp` extra needs Python 3.10 or later.

**Declare both artifacts.** The helper artifact goes next to the base dependency, not in place of it:

```xml
<dependency>
    <groupId>com.anthropic</groupId>
    <artifactId>anthropic-java</artifactId>
    <version>3.27.0</version>
</dependency>
<dependency>
    <groupId>com.anthropic</groupId>
    <artifactId>anthropic-java-mcp</artifactId>
    <version>3.27.0</version>
</dependency>
```

Gradle projects use the same coordinates: `implementation("com.anthropic:anthropic-java:3.27.0")` and `implementation("com.anthropic:anthropic-java-mcp:3.27.0")`.

**Learn the four calls on `BetaMcp`.**

- To let Claude use the server's tools, call `BetaMcp.mcpTools(tools, mcpClient)` and give the result to `client.beta().messages().toolRunner()`, the tool runner that handles tool execution automatically.
- To send an MCP prompt, convert its messages with `BetaMcp.mcpMessages(messages)`.
- To include a resource in a message as content, use `BetaMcp.mcpResourceContents(resource)`.
- To prepare a resource for upload as a file, use `BetaMcp.mcpResourceFiles(resource)`.